**Scope of HIPAA readiness on Claude Models on Google Cloud (Anthropic managed)**

HIPAA readiness covers the entire organization when enabled on Claude Models on Google Cloud (Anthropic managed). It isn't inherited, so having it on another Anthropic organization doesn't extend it to this one. It also can't be reversed: after enablement the configuration is permanent. Two things should be reviewed beforehand, namely the feature eligibility table and the description of what HIPAA readiness does not cover.